`chat_cowork_unified_metrics` is an optional field on rows from Get Connector Usage (`GET /v1/organizations/analytics/connectors`), a beta Claude API endpoint for Claude Enterprise organizations that requires a `read:analytics` key. It reports connector use recorded while members had Chat and Cowork unified turned on, the setting that puts Cowork's features inside claude.ai chat. The field splits into `chat`, for chat conversations, and `sessions`, for Cowork sessions. It is omitted where Chat and Cowork unified is not available, and in date-range mode a count is null where it cannot be computed.